Noor owns a mobile app's backend and notices that its repository no longer appears in the team's Claude Security project. She did not take it out, and she wants to find the person who did before putting it back.

Her administrator can look this up in the Claude Compliance API activity feed. Taking a repository out of a Claude Security scan project produces the activity `claude_security_scan_project_asset_removed`, a `ClaudeSecurityScanProjectAssetRemoved` object in which the asset is the repository:

```http
GET /v1/compliance/activities?activity_types[]=claude_security_scan_project_asset_removed
```

The activity includes `actor`, `asset_id`, `scan_project_id` and `workspace_id`. Here `scan_project_id` identifies the project that the repository was removed from, in the form "spj_...". The administrator picks out the removals with Noor's project ID, checks `asset_id` for the repository and reads `actor` to tell her whom to contact.